**Troubleshooting Claude in Chrome: four common snags**

These entries cover Claude in Chrome, the Google Chrome extension for paid Claude plans (Pro, Max, Ultra, Team, and Enterprise) that lets Claude act on websites for you.

*I can't install or use the extension on my Team or Enterprise plan.* Your admin controls whether the extension is enabled for the organization, so contact that person. Admins can also restrict which websites Claude is allowed to access by using allowlists and blocklists.

*I can't record a workflow.* Recording, where you demonstrate a repetitive same-pattern task so that Claude learns to repeat it, doesn't work when the side panel runs as a Claude Cowork session. It needs the classic (previous) side panel. Click the three dots in the panel's upper right corner and select "Switch back to classic." Then click the record icon in the extension panel, carry out the steps, stop the recording, and save the result as a shortcut to use later.

*I'm not sure a long task continues when I look away.* Changing tabs is fine, since Claude keeps going through complex, multi-step workflows in the background. The condition is that Chrome stays open. Turn on notifications to be alerted when Claude needs permission or has completed the task.

*The task stops at a login page.* With 1Password for Claude, which is in beta on macOS, Claude can request the login from 1Password instead of stopping there. Every request needs your biometric approval. 1Password then fills in the credential directly, and Claude never sees your password or one-time code.